**The `runsc` runtime**

`runsc` is the runtime that lets Docker run a container under gVisor, the isolation technology that intercepts system calls in userspace. To use it for a Claude Code or Agent SDK agent container, install `runsc` and then register it with the Docker daemon in `/etc/docker/daemon.json`:

```json
{
  "runtimes": {
    "runsc": {
      "path": "/usr/local/bin/runsc"
    }
  }
}
```

After registration, select the runtime by name when starting the agent's image, here called `agent-image`:

```bash
docker run --runtime=runsc agent-image
```